Python code that calls `client.beta.agents.create`, `client.beta.sessions.events.send` or `client.beta.sessions.events.stream` is using a beta product, as the `beta` segment of each path shows. That product is Claude Managed Agents, including its async tools feature for running slow custom tools in the background. The header value that identifies this beta is `managed-agents-2026-04-01`.